Copying a Claude API request body into a Terraform file is unreliable, because the shapes can differ in the beta `anthropics/anthropic` provider. JSON that names a variant through a `type` field is written in HCL with the variant name as the key, and per-tool settings sit under the tool's own name. Take the arguments from each resource's page on the Terraform Registry instead.

| Goal | Provider form |
| --- | --- |
| The API's `{"type": "auto"}` | `{ auto = {} }` |
| Disable `web_fetch` in a Managed Agents toolset's `configs` | `{ web_fetch = { enabled = false } }` |